**A one-way move that keeps existing work**

Chats, tasks, projects, and settings all carry over when a Pro, Max, or Ultra account stops showing separate **Chat** and **Cowork** options, and the subscriber has nothing to turn on for that to happen. Returning to the two separate options afterward isn't possible on these plans. The destination of this move is the unified Claude experience, where chat and Claude Cowork share a single conversation.